Opening weekend at a ski resort produced three complaints about its Claude chatbot: it misread a question about lesson times, it wandered into restaurant tips for another town, and it kept an upset guest in chat when staff should have stepped in. Each maps to a task metric for a Claude support chatbot, and each has a 95 percent benchmark.

Query comprehension accuracy covers the misreading. Review a sample of conversations and judge whether Claude correctly interpreted the customer's intent, the critical next steps and what successful resolution looks like. Aim for 95 percent or higher.

Topic adherence covers the wandering. Aim for 95 percent of responses directly related to the topic or the customer's specific query.

Escalation efficiency covers the missed handoff. Compare correctly escalated conversations with those that should have gone to a human but did not, and aim for 95 percent accuracy or higher.